**Briefing: What Comes with Color Palette Generator and Who Stands Behind It**

*Subject.* Color Palette Generator is a Claude plugin for choosing colors, made by Pagespool and listed in the marketplace on claude.com. This briefing covers its developer status and its contents.

*Developer status.* The plugin's developer tier is shown as "Verified". In the Claude marketplace, that word marks plugins that come from developers whose identity has been verified by Anthropic. The stated subject of the verification is who the developer is.

*Contents.* Under the heading "What's included", the listing names two components.

- The first, "Pagespool for pastel", connects to the address api.pagespool.com.
- The second, color-palette-generator, comes with a description of the situations it is intended for.

*Intended use of color-palette-generator.* The description begins, "Use when someone asks which colors go together or what color something should be". Its examples are drawn from homes and events. Someone furnishing a home might ask what goes with a green sofa. Someone planning a wedding might ask what goes with navy blue. Someone about to paint might ask what color suits the walls or the front door. The sofa and wedding questions ask which colors go with a given one, and the painting questions ask what color a particular thing should be.